The `client_id` parameter in Claude's request to a connector's authorization endpoint holds the client ID that your server uses for Claude. A request looks like this after the person picks **Continue with Claude** in connector sign-up with Claude (beta):

```text
https://auth.example.com/authorize?response_type=code&client_id=CLAUDE_CLIENT_ID&...&idp_hint=claude
```

This value is different from the client ID of the OAuth app that you set up in the Claude Console.